**Shrinking Claude Code's memory index so all of it loads**

To get every entry of the auto memory index loading again after it outgrows 200 lines or 25KB, reduce each entry to a single line, relocate the longer detail to topic files, and combine or remove whatever is out of date. Claude can carry out this cleanup, either when left to continue or when asked, and editing by hand is also an option. The file to compact is `MEMORY.md`.